**Q: One of our long sessions outlived its token and the server dropped its sandbox. This is Claude Managed Agents, self-hosted on Kubernetes with the `cma-sandboxes` chart. I figured the session can't take messages anymore. What happens if a user sends one?**

The message queues new work. A session token for a Claude Managed Agents self-hosted sandbox lasts a limited time, and the server drops a sandbox that is still running a session when its token expires. What gets dropped in that case is the sandbox. When your user sends the session its next message, new work is queued for that session.